**The Claude Security action in GitHub Actions scans with Opus unless I change it, doesn't it? Our pull requests are small and I'd like quicker results.**

No, the default is Fable. The action's `model` input defaults to `fable`, and that is the model Anthropic recommends for the scan.

Small pull requests do give you a choice. Anthropic says Sonnet 5.5 or Opus 5.5 also performs well on smaller pull-request scans, and that either may be a worthwhile tradeoff for development speed. You pick one by setting `model` on the `anthropics/claude-plugins-official/plugins/claude-security` step. If you do, Anthropic still recommends running a final scan on Fable before merging whenever possible.